Eight colleagues at a newsletter-publishing company use their Claude accounts to sign in to the product, and its OAuth app is limited to their organization. The product manager wants outside writers to get in too, without locking out the staff.

Signing in with Claude is a Beta Service, and the result of opening the app to other people depends on approval. If Anthropic has approved the app, anyone can sign in after a few minutes.

If Anthropic hasn't approved it, only test users can sign in until it does, and members who aren't test users lose sign-in when the app is opened. Up to 10 members can be kept by adding them as test users in the same save. With an unapproved app, the manager adds all eight colleagues as test users in the save that opens it.